# Code review: logging changed `.mdx` files in a Claude Code mod

The goal of this JavaScript hook is a transcript line for each `.mdx` file Claude changes. The draft under review has a timing flaw:

```javascript
// Draft
on('tool.call', { tool: ['Edit', 'Write'] }, async ($, e, next) => {
  if (e.file_path.endsWith('.mdx')) $.ui.log('Claude changed ' + e.file_path)
  return next(e)
})
```

**What is right.** On a `tool.call` event, the tool's name is `e.tool` and its arguments are fields of `e`, so `e.file_path` is the correct field for Edit and Write.

**What is wrong.** The line is logged too early. The permission check and the tool run only once `next(e)` is called, so the draft reports changes that may still be refused or fail. Await `next(e)` first, then inspect the result, where a refused or failed call has `deny` or `isError` set:

```javascript
on('tool.call', { tool: ['Edit', 'Write'] }, async ($, e, next) => {
  const result = await next(e)
  const changed = !result.deny && !result.isError
  if (changed && e.file_path.endsWith('.mdx')) $.ui.log('Claude changed ' + e.file_path)
  return result
})
```

Returning `result` untouched leaves Claude's view of the call the same. The log line doesn't alter it either, because `$.ui.log` writes a dim transcript line that Claude doesn't read.

**On the author's follow-up question.** Returning `{ deny: reason }` after the `await` would not roll back an unwanted edit. At that point a deny swaps your reason in for what `next` returned, and whatever the tool did remains done. For a tool that ran and succeeded, Claude gets the reason after a note; with Bash it reads like `Bash ran, and a plugin withheld its result:`.